**What the Clinical Trial Protocol Draft Generation skill does**

The Clinical Trial Protocol Draft Generation skill is a demo skill for Claude that turns early product documents into a first draft of a trial protocol. Its input is the initial documentation about a new medical device or an investigational drug. Its output is an initial protocol draft for a phase 2 or phase 3 clinical trial, written by following regulatory guidelines.

Four activities take the skill from that input to that output.

The first is regulatory research. The skill searches for FDA guidances that are relevant to the device or drug and uses them to determine the product's classification and its regulatory pathway.

The second is a look at what already exists. Two sources are reviewed here, OpenFDA and ClinicalTrials.gov, and the skill looks through them for predicate devices and for trials similar to the one being planned.

The third is statistical. To determine the treatment arm, the skill uses a statistically significant sample size calculator.

The fourth is the writing itself. The skill drafts an initial full protocol, and the structure it follows is the formal FDA/NIH template for IND (Investigational New Drug) and IDE (Investigational Device Exemption) protocols.

Two words in the description set expectations. "Initial" means that the result is a first draft of a full protocol. "Demo" means that the skill is a sample, offered as a starting point for people to customize for their own use cases.